A data engineer at a media company, Amara, reaches Claude through Google Cloud (Anthropic managed). Her team has shut down a tracing tool, and she wants to stop Claude from sending data to it using the Google sign-in that her terminal already has.

The Delete a Telemetry Destination endpoint removes a telemetry destination, a place the API sends spans to. On Google Cloud (Anthropic managed), the request goes to `claude.googleapis.com` under her project and is authenticated with a gcloud access token:

```bash
curl https://claude.googleapis.com/v1/projects/$ANTHROPIC_GOOGLE_CLOUD_PROJECT/locations/global/claudeOrganization/invoke/v1/organizations/telemetry_destinations/$DESTINATION_ID \
    -X DELETE \
    -H 'anthropic-version: 2026-10-21' \
    -H "Authorization: Bearer $(gcloud auth application-default print-access-token)"
```

She sets `ANTHROPIC_GOOGLE_CLOUD_PROJECT` to her project and `DESTINATION_ID` to the `tdst_...` ID. The gcloud command prints the token, which is sent as a Bearer token. Once deleted, the destination can't be read, listed, or restored.